**When run order makes a variant look cheaper or faster**

A variant in a Claude API eval can appear cheaper and quicker partly because of when it ran: it benefited from a warm cache while its competitor started cold. That portion of the gap reflects the test rig and not the variant. To catch it, compare how much of each variant's token use came from cache reads, and mark the result if the shares are materially different. The check is that cache hit rate is comparable across variants.